If you build on AWS and want Managed Agents with preserved thinking, the feature that decides which returned thinking blocks Claude can use, only one AWS option lists it, because both Amazon Bedrock entries name the Messages API alone. That option covers Claude Haiku 5.5, Claude Sonnet 5.5 and 5.6, Claude Opus 5.5 and 5.6, and Claude Fable 5.1 and 5.2 in Managed Agents and in the Messages API, with no Claude Mythos model. It is Claude Platform on AWS.